Zero data retention (ZDR) does not extend to Claude Managed Agents, the beta feature for autonomous agents on Claude Platform. A single exception exists: self-hosted Managed Agents under Legacy ZDR. A Managed Agents session, meaning a running agent instance inside an environment, is a stateful resource, and its transcript is kept until you delete it.